**Unauthenticated node agents near Claude Managed Agents sandboxes on GKE**

Many node agents listen without authentication, and the DaemonSets that deploy them typically tolerate the taint on a sandbox node pool. A Claude Managed Agents sandbox on Kubernetes could reach such an agent, along with sshd and the kubelet, through its node's ports. On GKE, where Dataplane V2 keeps every node's ports reachable and the boot of the nodes is not yours to change, the remedy is to keep those DaemonSets off the sandbox pool or the whole cluster. NetworkPolicy is no substitute, because it cannot enforce a block on node ports.